**Getting advice requested before an approach is chosen**

A tricky design choice or an unexamined failure mode is a reason for an executor model to ask for guidance before it settles on a plan. With the Claude API's advisor tool (beta), a Python application can say so in a short user message when no advisor call has happened yet:

```python
messages.append({
    "role": "user",
    "content": (
        "You have not consulted the advisor yet. If the task has a non-obvious "
        "design decision or a failure mode you haven't ruled out, call advisor "
        "now before committing to an approach."
    ),
})
```

Anthropic's example stores that string as `NUDGE_TEXT`, and the technique is the mid-conversation nudge, meant for Haiku rather than Opus executors.